A plugin that a user installed from a marketplace added from a local folder or file, or from a marketplace in `allowedPluginMarketplaces`, is left out of the user-installed group whose folders Claude can read outside `allowedWorkspaceFolders`. Plugins from other marketplaces are readable with Read, Grep, and Glob from Claude Desktop 7.37095.0, and so are plugins marked `true` under `enabledPlugins` in the device's Claude Code managed settings, on a recent enough version. Write and Edit remain refused. These rules govern local Claude Desktop Code sessions in which `disableSideloadFlags` is `true`.